When files, instructions, and memory should carry over from one Claude Cowork session to the next, the working location to choose is a Project. All three are retained inside it between sessions. A new one is made by going to Projects in the sidebar, and Work in a folder in the chat bar is where the user picks the location Cowork will read from and write results to.